**Code Review: An Adapted MCP Tunnel Compose File**

A teammate adapted the reference Docker Compose deployment of MCP tunnels for Claude Platform (research preview). The reference is one approach, and each operator is responsible for fitting it to their organization's security requirements. This excerpt lost several of its settings:

```yaml
cloudflared:
  image: cloudflare/cloudflared
  command: tunnel --no-autoupdate run --url http://localhost:8080
  environment:
    - TUNNEL_TOKEN

mcp-proxy:
  image: us-docker.pkg.dev/anthropic-public-registry/images/mcp-proxy
  volumes:
    - ./config/mcp-proxy.yaml:/etc/mcp-gateway/config.yaml
    - ./data:/data
```

**Networking.** The cloudflared command and `TUNNEL_TOKEN` variable are right, but `localhost:8080` is meant to reach the proxy. That depends on sharing the proxy's network namespace, so restore `network_mode: "service:mcp-proxy"`.

**Mounts.** Both proxy paths are correct, yet the reference ends each with `:ro`. Among the tunnel containers, `setup`, which provisions the credentials, is the one that mounts `./data:/data` writable.

**Images.** Neither is pinned. The reference fixes each by SHA-256 digest, for example `cloudflare/cloudflared@sha256:0e56c13c7058fcef9c4f0e7d83372f82330548dbf8f8b366f3d8b506526d93b2`.

**Hardening.** Add this block back to both services:

```yaml
  user: "65532:65532"
  read_only: true
  security_opt:
    - no-new-privileges:true
  cap_drop:
    - ALL
```

In order, these lines run the process as non-root, make the filesystem read-only, block privilege escalation and drop every Linux capability.

**Scope.** The file installs the tunnel stack on a single host. If availability becomes a goal, the same configuration can be replicated across several hosts.